A ski resort's operations board gives each agent a colored dot: green for working, gray for done. One dot went blank while the snow-report helper was recovering from an error, since the board knew only two states.

Claude Managed Agents (beta) represents each agent in a multiagent session as a `SessionThread`, and its `status` takes one of four values:

- `running`: the thread is active.
- `idle`: it is awaiting input or paused at the session's shared budget.
- `rescheduling`: it is rescheduling after a retryable error.
- `terminated`: it has ended, for example after being archived or hitting an unrecoverable error.

The board needs four colors. Its headline dot can use `session.status` directly, because the session's status is aggregated from its threads. If the lift-schedule helper alone is `running` while the coordinator and the rest sit idle, `session.status` is `running`.